Employee resistance or training needs was named as an AI agent deployment challenge by 36% of enterprises and 38% of mid-market companies, but by 51% of startups and small and mid-sized businesses. The figures count challenges already encountered as well as anticipated ones. That gap is described as a distinct challenge for smaller businesses, tied to the human side of adoption, in the 2026 State of AI Agents Report on claude.com.